**What is the Scalable Capital plugin I keep seeing in the Claude marketplace?**

The Scalable Capital plugin is an entry in the Claude marketplace on claude.com that links Claude to Scalable Capital. Its listing sums up the purpose in one line: "Explore your Scalable Capital portfolio, research securities and manage your investments." In practice that covers three kinds of activity. You can look through what you hold with Scalable, look up information on securities, and take management actions such as handling watchlists, alerts, savings plans and supported orders. The listing carries an "Add to Claude" button for connecting it.